**Questions and Answers: How Far a Sample Size From the clinical-trial-protocol Skill Can Be Relied On**

*Is the figure final?*
No. The clinical-trial-protocol skill in anthropics/healthcare has every protocol carry a disclaimer that the calculations are preliminary and need biostatistician review and validation before the study begins. The disclaimer adds that updated assumptions or regulatory feedback may lead to an adjusted final sample size.

*What supports the assumptions?*
The protocol lists similar trials by NCT number and names the software that performed the calculation. nQuery, PASS, R and SAS PROC POWER are the examples the skill offers.

*What happens if the assumptions are off?*
Three sensitivity analyses probe robustness by recalculating N per arm. One multiplies the effect size by 0.8, another multiplies it by 1.2, and the third multiplies the standard deviation by 1.2. The drafted conclusion calls the sample size robust to moderate deviations and cautions that a substantial gap between assumed and actual effect size or variance may leave the study underpowered or overpowered.

*Does the sample size cover secondary endpoints?*
It is powered only for the primary efficacy endpoint, and the protocol acknowledges the lack of formal power for multiple comparisons across all secondary endpoints. If power is limited, those analyses may be regarded as exploratory and hypothesis-generating. Key secondary endpoints slated for formal testing still need stated hypotheses, along with a statement of whether testing is conditional on a significant primary result.

*What if there are several primary endpoints?*
The skill directs the protocol to give hypotheses for each one and to specify a multiplicity adjustment.